A product designer asks for variants of a clamp, forgetting that a colleague left half-finished edits open in that same Fusion model before lunch.

Step 1 of the prior-model procedure in Claude for Manufacturing (`adapt-prior-model.md`) is meant to catch this. Before copying an existing model, Claude is told to record, read-only:

- its name, document reference and version number
- its parameters, and which of them drive geometry, per `parametric-check.md`
- its bodies and sketches, by name
- whether it has unsaved changes

Unsaved changes mean Claude stops. Someone has work open in the model, and a save-as would carry that work into the new document. Claude asks the user to save or discard the changes themselves. The recorded names and version number are used later to check the copy and to confirm that the original did not change.